Mei wrote her own server for a school district's help desk bot, but after she saves its address in Zoom Marketplace the green checkmark never appears. Zoom's check of her URL is failing.

The Zoom plugin's chatbot setup example, in Anthropic's knowledge-work-plugins repository, says that when URL validation of a Team Chat bot fails, the endpoint must be made to return both `plainToken` and `encryptedToken`. The `plainToken` arrives in the payload of Zoom's `endpoint.url_validation` request. The `encryptedToken` is its HMAC-SHA256 hash in hex, keyed with `ZOOM_VERIFICATION_TOKEN`. The example's handler does this:

```javascript
function handleUrlValidation(req, res) {
  const { plainToken } = req.body.payload;

  const encryptedToken = crypto
    .createHmac('sha256', process.env.ZOOM_VERIFICATION_TOKEN)
    .update(plainToken)
    .digest('hex');

  return res.status(200).json({
    plainToken,
    encryptedToken
  });
}
```

Mei checks that her own response carries both fields.